Four questions produce a map of a research project's decision tree: What was the intended path? Where might alternative paths emerge? What determines which branch to take? What could change the landscape? Their answers are, in order, the initial plan, the branch points, the decision criteria and the new information. Anthropic's bio-research plugin asks them in the first phase of the workflow of its Decision Tree Navigation skill.